**What enabling the Chatbot feature adds to a Zoom app**

Turning on the Chatbot feature for a Zoom app is how the app gains the typical "scope" of the bot-level Chatbot API, which is the API used when messages should appear as a bot. The Zoom plugin's team-chat skill, in the partner-built Claude plugin for Zoom integrations, identifies that scope as `imchat:bot`.